**Annotated listing: one comprehension that selects Claude models**

Four lines of Python are enough to choose Claude models by capability at runtime. This listing asks the Models API, which reports each model's limits and features, for every model with adaptive thinking and a context window of at least 200,000 tokens. Here `client` is a Claude Python SDK client.

```python
matches = [m for m in client.models.list()
           if m.capabilities
           and m.capabilities.thinking.types.adaptive.supported
           and (m.max_input_tokens or 0) >= 200_000]
```

**Line 1, the loop.** `client.models.list()` returns a page object that auto-paginates when iterated. The comprehension loops over that object directly and does not use `.data`.

**Line 2, the guard.** A model's whole `capabilities` object can be `None`. The test `m.capabilities` skips such a model before any deeper attribute is read.

**Line 3, the feature.** The path runs through `thinking`, `types` and `adaptive` to the `supported` flag. An application that needs vision would test `m.capabilities.image_input.supported` here.

**Line 4, the size.** The context window is `max_input_tokens`. Writing `max_tokens` here would compare the maximum output length, which is a different value. The `or 0` turns an empty value into zero, so the comparison runs and the model simply fails the test.

**A caution when adapting it.** The guard on line 2 protects only the top level. Individual entries such as `context_management.compact_20260112` can be `None` even when `capabilities` is present, so a filter that reads one needs its own check:

```python
with_entry = [m for m in client.models.list()
              if m.capabilities
              and m.capabilities.context_management.compact_20260112 is not None]
```